**Q: What do I actually type to tell the Claude API "cache up to here"?**

Add a `cache_control` field to a content block, with the value `{"type": "ephemeral"}`. That marker is called a breakpoint, and the cache key is derived from the exact bytes of the rendered prompt up to it. The marker sits on a block, such as a text block in `system` or a content block inside a message. In request JSON:

```json
"system": [
  {"type": "text", "text": "<instructions>", "cache_control": {"type": "ephemeral"}}
]
```

A block inside a message takes the same field:

```json
"messages": [{"role": "user", "content": [
  {"type": "text", "text": "<shared context>", "cache_control": {"type": "ephemeral"}},
  {"type": "text", "text": "<varying question>"}
]}]
```

Caching is a prefix match, so any change in the bytes ahead of a breakpoint invalidates it.